A passing result doesn't prove that the IAM roles for Transcripts and Safety Cases work on your own bucket in the Enterprise Frontier Safeguards beta. Those roles can fail while Anthropic's once-a-day test still passes. That test, the daily check, covers every bucket in use by a workspace and every **Draining** bucket, one that a workspace formerly used and none uses now. Separately, Anthropic checks a bucket ahead of its first use by a workspace.